A customer-managed encryption key, HIPAA readiness and zero data retention are three data settings that a Claude Console organization can have, and each one blocks connector submission in the Console. The block applies to sign-up from your connector, the feature in the Signing in with Claude beta that offers **Continue with Claude** in a dialog box to people who add your connector. These three settings are examples, so the list isn't necessarily complete. An organization with such a setting contacts Anthropic support instead of submitting its connectors in the Console.